Discovery mode, written as `"jwks": { "type": "discovery" }`, is the setting to use when registering Google Cloud as a federation issuer for Workload Identity Federation on Claude Platform. The issuer record identifies who signs the identity tokens that workloads exchange for Claude API access tokens. Google publishes its OpenID Connect (OIDC) discovery document publicly, which is why this mode fits. The full issuer definition is:

```json
{
  "name": "gcp",
  "issuer_url": "https://accounts.google.com",
  "jwks": { "type": "discovery" }
}
```